**Pathmode evidence and implementation tools**

Pathmode is a Claude marketplace plugin whose MCP server connects Claude Code, Cursor and other AI agents to a product team's Intent Layer. Its tool list has three evidence tools:

```
query_evidence
create_evidence
link_evidence
```

It also has three implementation tools:

```
log_implementation_note
record_implementation_finding
verify_implementation
```

These six are part of the 22 tools that the Pathmode listing names.